**I assumed a component file in the Claude Agent SDK email demo just needs a default-exported React component. Is that enough?**

No. Under the UI State and Components Specification for the email agent in `anthropics/claude-agent-sdk-demos`, every component file has two named exports. One is the React component, called `Component`. The other is `config`, typed as `ComponentTemplate`, which carries four fields: `id`, `name`, `description` and `stateId`. The `stateId` field names the UI state (the persistent data stored in the database) that the component uses. Here is the TypeScript config of a spending chart tied to the financial dashboard state:

```typescript
import { ComponentTemplate } from '../../types';

export const config: ComponentTemplate = {
  id: "spending_chart",
  name: "Spending Chart",
  description: "Visualizes expenses over time by category",
  stateId: "financial_dashboard"
};
```

The same file then declares `export const Component`.